Nightly jobs at a log-summarization service depend on two large accounts: one allows $400 of charges a month and the other set no limit. The founder has delayed a logo refresh for fear that both will drop to $50 USD. The service bills its customers' organizations through Linked billing, a beta Claude Platform OAuth feature.

A new logo does send the live app to Anthropic's review, unless Anthropic invoices the founder's organization for API usage. Existing spend caps survive that: each linked organization keeps its setting, whether above $50 USD or uncapped. The catch is editing. During the review, any change to a cap follows the testing rules, so a customer can't set more than $50 USD or remove a cap. Those rules end only on approval, and a **Not approved** result leaves them in force.